**Q: I assumed the proxy in our Claude Enterprise MCP tunnel rejects anything that doesn't come through the tunnel. So other pods in our cluster can't use it, right?**

That assumption is wrong. The tunnel stack's proxy (`mcp-proxy`) does not authenticate whoever calls it. A process with a network path to the proxy therefore also has a path to the MCP servers behind it.

The Helm chart includes a Kubernetes NetworkPolicy that blocks all ingress to the tunnel stack's pods, but it takes effect only when your cluster's network plugin enforces it. Having the policy installed is not enough, so confirm that your plugin actually enforces it before you count on that block.